**Q: I figured Claude Managed Agents looks up a vault credential by the display name I gave it. Is that how the right secret gets matched to the right service?**

No, the key is a different field, and it depends on the category. MCP credentials (`mcp_oauth`, `static_bearer` and `wag`) are keyed by `mcp_server_url`. At session runtime, when the agent connects to a server at that URL, the token is injected automatically. Credentials of type `environment_variable` are keyed by `secret_name`, which is the name of the environment variable, for example `NOTION_API_KEY`. A Slack MCP credential therefore matches on a URL such as `https://mcp.slack.com/mcp`, whatever its label says. Vaults, the per-user credential collections, are in beta under the header `managed-agents-2026-04-01`.